`zoom_commerce:read:product_catalog:admin` is the granular OAuth scope shared by every Zoom Commerce Product Catalog endpoint in the Zoom plugin's scopes reference, a file in the anthropics/knowledge-work-plugins repository. Three endpoints use it. One gets the details for a Zoom product or offer, another gets the pricebook in a downloadable file, and the third gets the Zoom Product Catalog for a Zoom Partner.